**Q: A teammate says that if our skills live in a GitHub repo, Claude Managed Agents can pick them up without us uploading anything. Is that so? Any catches?**

Your teammate is right. When a session mounts the repo as a `github_repository` resource, skills are discovered automatically, with no upload and no `skills[]` entry, provided they sit at exactly this path in the repo root:

```
.claude/skills/<name>/SKILL.md
```

Several conditions apply. Discovery works only in cloud sandboxes, and it needs the `read` tool, which is on by default. The scan happens once, at session start, from the checked-out branch or commit.

There is also a security warning: repository skills are agent instructions, so mount only repositories you trust.